When Claude asks for external data during tool use, the code that fetches it runs on the developer's server. The server executes the lookup, such as a call to a weather API, and passes what it retrieved back to Claude so the model can answer. A developer building on Claude with Amazon Bedrock therefore writes this fetching code as part of the application. The stage is named data retrieval, and it sits third in the tool use flow, between Claude's tool request and its final response.